A session that fills its volume can take the database down in self-hosted Claude Managed Agents on Docker Compose, since both occupy the same Docker disk. Once no space is left, PostgreSQL can stop within minutes, after which even reads fail. The sign to act on is a `529` error on requests that write data. Inspect the disk immediately (`df -h` works on Linux). Free space on the disk suggests that the server might be under load, and retrying the request is the next step.